**Q: I use Claude Code with my Pro account and share my sessions to improve Claude. Does anything scrub sensitive stuff out of them?**

Anthropic filters or obfuscates sensitive data in the chats and coding sessions that consumer users allow it to use. The tools and processes for this are derived from its work on privacy-preserving analysis tools, described at https://www.anthropic.com/research/clio. This protection covers Claude Free, Pro and Max, including Claude Code when it is used with those accounts. It works alongside other measures, such as de-linking your data from your user ID before review and limiting access to a small number of model training personnel. Anthropic still recommends thinking carefully before you share passwords, private login credentials, or confidential business documents in a session.